**Decision guide: does the Vals plugin fit a project?**

Three questions help in judging whether Vals, a plugin in the Claude marketplace, matches a piece of work.

*Where will the project be built and deployed?* Vals is made by Val Town for building and deploying on Val Town. A project headed for that platform matches the plugin's stated purpose.

*Is the Val Town MCP server wanted?* MCP is short for Model Context Protocol. Val Town's listing says that the plugin bundles this server, so it comes as part of Vals together with a group of platform skills, meaning skills for the Val Town platform.

*Does the work touch an area that the skills cover?* The table pairs a kind of task with the skill area as Val Town names it.

| If the project involves | The listed skill area is |
|---|---|
| HTTP | HTTP vals |
| work on a schedule | cron/intervals |
| a SQLite database | SQLite |
| mail | email |
| authorization with OAuth | OAuth |
| an interface written in React | React UI |
| outside services | third-party integrations |
| a starting template | templates |

As an example, a developer planning a Val Town project with a React interface, a SQLite database and a scheduled job would find three matching areas in the Vals bundle: React UI, SQLite and cron/intervals.